A technology lead at a regional bank, Tomasz, reviews tools before the deal team adopts them. He wants to see what happens behind the shortcut that his colleagues would use to draft a confidential company write-up, and where the drafting work is handed off.

In the Investment Banking plugin from the GitHub repository anthropics/financial-services, the `/cim` command points Claude to a skill named `cim-builder`. CIM stands for Confidential Information Memorandum. The command's instruction to Claude reads:

```
Load the `cim-builder` skill and structure a CIM for the specified company.
```

Claude is told to do two things: load `cim-builder`, then structure the memorandum for the company that was specified. The plugin lists `cim-builder` among its Deal Materials skills, described as "Draft Confidential Information Memorandums". To understand how the memorandum gets drafted, Tomasz should look at that skill next.